To cut off Anthropic's ability to decrypt your Claude data, plan for a delay of about an hour rather than an instant stop. The means are disabling your customer-managed encryption key (CMEK), the key you hold in your own key management service, or removing Anthropic's access to it. If you disable the key at noon, some in-flight requests could go through until 1 p.m., since the change needs as long as 1 hour. Requests fail from then on.